**Service Specific Terms for the Development Partner Program**

The Service Specific Terms for the Development Partner Program are the terms that Anthropic asks an admin to accept when enrolling in its optional program for sharing Claude Code sessions. On a prepaid billing account, the request to agree appears after the admin clicks "Join" in the program's section under Settings > Privacy controls in Claude Console. The admin doing this must be authorized by the organization to enter into agreements.